More than 500 files is the threshold at which a codebase counts as large for the claude-automation-recommender skill (claude-code-setup plugin, anthropics/claude-plugins-official), and that signal leads it to suggest the code-reviewer subagent for parallel code review. Two other signals lead to other Claude Code subagents, meaning specialized reviewers or analyzers. Authentication or payments code points to security audits, done by security-reviewer. An API project points to OpenAPI generation, done by api-documenter.